An agency developer named Hannah maintains a dozen older services that call Claude without saying which geography to use. She would like them to use the US geography without editing each codebase, while newer services stay free to choose.

The field she needs is `data_residency.default_inference_geo` in the Claude API's Create Workspace endpoint (`POST /v1/organizations/workspaces`, beta organization API). It is the inference geo applied when a request omits the parameter. It accepts `"global"` or `"us"` and defaults to `"global"`.

```json
{
  "name": "Legacy Services",
  "data_residency": {
    "allowed_inference_geos": "unrestricted",
    "default_inference_geo": "us"
  }
}
```

One rule applies: the default must be a member of `allowed_inference_geos`, the set of permitted geos, unless that field is `"unrestricted"`. If Hannah later creates a Workspace with the list `["us"]`, its default has to be `"us"`.